# Pull Request: Add Plugin Tools Only When They Are Enabled

**Context.** Our assistant runs on Claude Sonnet 5.5 through the Claude API. This model has preserved thinking: a `thinking` block's signature covers the tool set and prior messages, and a mismatch costs the later reasoning or the request. We offer a large plugin catalogue, and a typical conversation uses few of its tools.

**Change.** Tools from plugins that aren't enabled no longer appear in `tools`. On the turn a plugin is enabled, the harness does two things:

1. It appends the tool's definition to `tools` with `defer_loading: true`.
2. It appends a `role: "system"` message containing a `tool_addition` block, after a user message, using the beta `mid-conversation-tool-changes-2026-07-01`.

The same path handles an MCP server that connects late and a permission granted partway through a session.

**Why appending is safe.** A deferred tool that nothing has referenced falls outside the prefix the API compares. The harness refuses to append a non-deferred tool.

**Alternative considered.** We could declare every plugin tool up front as deferred, store that array and replay it. That layout suits a small fixed set of tools, where only a few entries may not be ready. We rejected it for two reasons. The catalogue is large and mostly unused, which is the case for adding tools as they become available. Our requests also include the tool search tool, which can discover a deferred tool and call it, so a disabled plugin declared in advance would still be reachable.

**Unchanged.** The non-deferred core tools declared in the first request stay as they are.